A newsroom's fact-checking tool has a sidebar that should show only the agents that are working or waiting. Right now it fetches every thread in the session and throws away the unwanted ones in the browser.

The thread list in Claude Managed Agents (beta) can do this filtering. A session thread holds one agent's work, and the request that lists a session's threads accepts a `statuses[]` parameter. Adding it limits the result to threads with that status. To allow more than one status, repeat the parameter:

```
?statuses[]=running&statuses[]=idle
```

That query returns the threads that are `running` together with those that are `idle`, which matches the sidebar. A narrower view of active checkers would send just `?statuses[]=running`. For the editor's full history view, leave `statuses[]` out, and threads of every status come back.